**Memory import timing on Claude's legacy memory experience**

On Claude's legacy memory experience, a completed memory import from another AI provider shows up in the user's memory within 24 hours. The legacy experience is the version where Memory sits in Settings > Capabilities, or where the updated Settings layout has a "Generate memory from chat history" setting. Imports are experimental, so Claude may not always incorporate the imported memories successfully, and Enterprise plans on the legacy experience can't currently import.